**Hi! I'm scripting our ZDR rollout in Python. Which SDK method records that a customer is eligible, and is there an argument people tend to forget?**

Use the beta user profile update in the Anthropic Python SDK, and remember `betas`. For this update, the SDK and the CLI both expect you to call the beta method and pass the beta yourself. A missing beta header returns `400`.

```python
client = anthropic.Anthropic()

profile = client.beta.user_profiles.update(
    "uprof_011CZkZCu8hGbp5mYRQgUmz9",
    policy_attestations={
        "efs_edc_20261119": {
            "type": "list",
            "eligibility_list_id": "elst_011CZkZEw1jJdr7oATSiWoB2",
        },
    },
    betas=["platform-efs-attestation-2026-11-05"],
)

print(profile.policy_attestations)
```

Swap in your end customer's `uprof_` ID and the `elst_` ID of the eligibility list version you matched against. The printed `policy_attestations` shows the zero data retention (ZDR) mark. Don't add any beta whose name starts with `user-profiles-`.